**Q: When Claude "uses" one of my application's functions as a tool, Claude executes it, right? So I just wait for the answer?**

No. With functions you supply, such as `get_current_datetime` or `add_duration_to_datetime`, Claude asks and your own server does the executing. The exchange relies on two kinds of message blocks. A ToolUse block comes from Claude and requests a particular tool. Your server then calls the matching function and sends the output back to Claude in a ToolResult block. In multi-turn tool use, where one question needs several tools in sequence, this pair of steps repeats: Claude may read a ToolResult, find that it needs more information, and send another ToolUse block for your server to act on.